Priya, a contractor, has inherited a half-built Windows desktop app that is supposed to host Zoom meetings. She wants to know whether to read background first, copy working code, or chase the bug in front of her.

The zoom-meeting-sdk-windows skill, part of the partner-built Zoom plugin in Anthropic's knowledge-work-plugins GitHub repository, sorts its documents into four types that match those needs. Concepts explain why and how. Examples hold complete working code. Troubleshooting is for problem solving, and References hold lookup information, such as required virtual methods and platform setup.

Priya can start in `concepts/` for the design, take code from `examples/`, open `troubleshooting/` when something breaks, and check `references/` for details. The skill says these documents were created from actual debugging of a non-functional Zoom SDK sample, which is close to the state of her project.